**Version floor for each worker implementation**

The `ant` CLI and the Python, TypeScript, and Go SDKs each have a minimum version for running inside a self-hosted Claude Managed Agents (beta) sandbox with only the work item's secret, the per-session credential, and no environment key.

| Worker | Minimum version |
| --- | --- |
| Python SDK | 1.5.0 |
| TypeScript SDK | 0.125.0 |
| Go SDK | 1.72.0 |
| `ant` CLI | 1.32.0 |
| `ant` CLI with memory stores | 1.33.0 |

Later versions also work. A worker below its minimum runs no tool calls and exits with an error naming the environment key. Adding the key is the wrong response to that error.